**Using skills and running tools from Ruby: version history**

Running tools through the SDK's run-tools implementation became available to Ruby developers on 2025-11-07, with anthropic-sdk-ruby 1.14.0. Working with skills had been possible a little longer, because the Anthropic Ruby SDK took on Agent Skills on 2025-10-16 in release 1.12.0. A project that wants both should be on 1.14.0 or later.